A plugin connects halfway through a session and the tool list grows; later a tool is withdrawn. For a Claude API harness on Claude Fable 5.2 or another preserved-thinking model, changing the tool set directly means the earlier `thinking` blocks no longer match the conversation that produced them, so the reasoning is dropped or the request fails. The append-only alternative keeps each tool's entry in the `tools` array and expresses the change separately, through `tool_addition` when a tool arrives and `tool_removal` when it goes away.